**Planning an integration that ends with a Word file in hand**

An engineer sketching a feature that turns a written request into a Word report should plan for three stages of work against the Claude API. The opening stage is one Messages API call that switches on code execution and lists the Word Skill (`docx`) under `container.skills`. The middle stage is parsing: the response carries a reference to the generated file, and the code extracts its file ID. The closing stage downloads the report through the Files API using that ID. This sequence is the workflow for Anthropic's pre-built Agent Skills, and it is the same for `pptx`, `xlsx` and `pdf`.